At Yusuf's company, one login service issues tokens for a dozen internal systems. His reporting server accepts any token whose signature checks out, and a reviewer suggested also requiring the company-wide label `api`.

Neither is enough for an OAuth-protected MCP server, which must always validate the token's audience, the `aud` claim that says which service the token is meant for. A correctly signed token from the right authorization server might have been issued for another service.

Yusuf should compare the audience exactly with his MCP server's URL, such as `http://localhost:3000/mcp` during local testing. The alternative is an identifier that the authorization server uses for this server only. A value that several servers share, such as `api`, should not be accepted, so the reviewer's suggestion is out.